Having the most advanced AI will not necessarily put an organization in the best position as AI agents are adopted, according to Anthropic. The advantage is expected to go to organizations whose fundamentals leave AI-assisted scanning with fewer bugs to find in the first place, and whose agent deployments "were architected for breach from day one." Anthropic addresses this forecast to security leaders in its guide "Zero Trust for AI Agents".